An e-book conversion service runs on a slim container image with few utilities installed. Occasionally Claude asks for a program that isn't there, and the developer wonders what to send back.

The service uses the Claude API's bash tool (`bash_20250124`), where the application executes each command that Claude names in a `tool_use` block. A missing program is reported as a failed tool call. The application continues the conversation with a `user` message holding a `tool_result` block, carrying the shell's message as `content` and `is_error` set to `true`:

```json
{
  "role": "user",
  "content": [
    {
      "type": "tool_result",
      "tool_use_id": "toolu_01A09q90qw90lq917835lq9",
      "content": "bash: nonexistentcommand: command not found",
      "is_error": true
    }
  ]
}
```

The `tool_use_id` value is the `id` of the `tool_use` block that requested the command, and the text tells Claude which program the shell couldn't find.